**Q: We run self-hosted Claude Managed Agents on Compose for testing and on Kubernetes for production, both with defaults. Why does the Compose one give up on smaller threads?**

The two deployments start with different memory limits, and by default the event read limit (`limits.max_event_read_bytes`, the most bytes of one thread's events read into memory) depends on that memory limit. The Compose `cma-server` container has no memory limit, which gives a read limit of 512 MiB. The Kubernetes server chart sets `server.resources.limits.memory` to 6 GiB, and 6 GiB gives 1 GiB.

To raise the limit on Compose, give the `cma-server` service 6 GiB or more in `docker-compose.yml`, then recreate the container once sessions are idle and their sandboxes have stopped. On Kubernetes, raise `server.resources.limits.memory`, raise `server.goMemLimit` too if you set it, and apply the change.